Consolidated billing is Anthropic's term for how customers are charged for Claude in Microsoft Foundry. Claude usage there appears on the customer's Azure invoice, listed alongside other services. Anthropic says that this arrangement simplifies expense management. It belongs to a wider design in which Claude in Microsoft Foundry works with the Azure authentication, billing and governance that a customer already has.